# Design note: keeping a local copy of projects current

**Goal.** A scheduled job mirrors project metadata from Claude's Compliance API, using the List projects endpoint, `GET /v1/compliance/apps/projects`.

**Available time filters.** The endpoint takes two optional query objects, `created_at` and `updated_at`. Both accept four bounds written as RFC 3339 date-time strings: `gt` for after, `gte` for at or after, `lt` for before, and `lte` for at or before.

**Decision 1: windows overlap.** The job does not resume from the newest `created_at` it has seen. A newly created project can show up behind projects that were already returned, so a tight `created_at.gte` or `created_at.gt` bound could skip it. Each window instead opens well before the previous poll began.

**Decision 2: the store is keyed on `id`.** Overlapping windows return some projects more than once, and deduplicating by `id` removes the repeats. The job compares each identifier as a whole string, because IDs are opaque and use more than one prefix (`claude_proj_`, `chan_`). A project's kind is stored from `is_coordinated` rather than derived from the prefix.

**Decision 3: a second pass runs without time filters.** A project can join the list carrying earlier timestamps. Listing those projects requires omitting the time filters, so the job also performs an unfiltered sweep.

**Decision 4: `updated_at` is not an activity signal for coordinated projects.** A project with `is_coordinated` true holds remote sessions rather than chats. Its `updated_at` moves only when the project's own record changes, and a message in one of its sessions does not move it. The job therefore treats that timestamp as a record-change marker for such projects.